**When a message between Claude Code team agents counts as sent**

A full disk or a directory that isn't writable stops delivery in an agent team: the sender gets an error, and no message goes out. The rule covers plain text and protocol messages alike, including plan approvals and shutdown requests, since Claude Code reports success only after a successful write. On the reading side, a malformed entry is flagged as an error and deleted without holding up the valid ones. The file involved is the recipient's mailbox, stored as JSON at `~/.claude/teams/{team-name}/inboxes/{agent-name}.json`. This is part of the experimental agent teams feature, enabled by `CLAUDE_CODE_EXPERIMENTAL_AGENT_TEAMS=1`.